The infrastructure engineer at a brewery-inventory software vendor receives a ticket: "Give the reorder-suggestion service permission to call Claude." The service runs on Claude Platform on AWS, and her first draft of the policy guesses at permission names by analogy with other AWS services.

Guessing is unnecessary. On Claude Platform on AWS, IAM governs access to API capabilities, and Anthropic publishes a reference of what each capability requires: the IAM action names, the resource ARNs (the identifiers of the resources that a policy applies to) and example policies.

```bash
curl https://platform.claude.com/docs/en/api/claude-platform-on-aws-iam-actions.md
```

She asks the developers which Claude API capabilities the service calls, looks up each one, and builds the policy from the listed actions and ARNs, with the examples as a template. The reference is specific to Claude Platform on AWS.